# Troubleshooting: plugins still change after you blocked updates in Claude Desktop on 3P

**Symptom.** You administer Claude Desktop on third-party (3P), you tried to stop automatic plugin updates, and plugin versions keep changing. Below, "the three keys" are `disableAutoUpdates` set to `true`, `disableNonessentialTelemetry` set to `true`, and `userPluginMarketplacesEnabled` set to `false`.

**The session is older than the key.** A key covers only Code sessions that begin once it has reached the device. A session that was already running can still update plugins.

**The user overrode you.** Setting `FORCE_AUTOUPDATE_PLUGINS` in their own Claude Code settings lets a user switch the Code session updates back on. Check those settings.

**The update came from Sync automatically.** In Claude Desktop 20.12914.0 or later, a marketplace that a user adds outside **Code** has this switch, and Claude Desktop itself updates the plugins while it is on. `DISABLE_AUTOUPDATER` has no effect on these updates. Any of the three keys stops them, and `FORCE_AUTOUPDATE_PLUGINS` can't restart them.

**The plugin lives on an SSH host or in WSL.** From Claude Desktop 20.3155.0, or 19.39161.0 with the Enterprise Admin Console, Claude Code also updates plugins installed on a Linux or macOS SSH host or in WSL, hooks included, without asking the user. `DISABLE_AUTOUPDATER` in the device's managed settings doesn't reach them, but the three keys do.

**The new version was copied over.** Even where Claude Code makes no updates on an SSH host, the host can receive a plugin that a local Code session updated. Claude Desktop copies the device's enabled plugins to the host at the start of an SSH session.